**Can Claude in Slack do recurring stuff on its own, or do I have to @ it every single time?**

You don't have to ask each time. Claude Tag supports standing work, which it calls a routine. A routine is a job that runs on a schedule, such as watching a channel, following a pull request, or posting status updates. You can hand Claude this kind of work from any channel it's in, and you do it with an ordinary message that says what you want:

```text
@Claude every weekday at 9am Pacific, post a summary of open threads in this channel and anything that looks like it's waiting on someone.
```

Send that message in the channel where the routine should run, and Claude posts the rollup each weekday morning without another prompt from you.